A developer at a logistics firm wants the company's freight-planning agents to run on a server that the firm operates. She looks for a way to get started and can't tell whom to ask.

The product she needs is self-hosted Claude Managed Agents, and access to it is requested through the customer's Anthropic account team. Her first step is to contact that team.

It is also worth checking whether colleagues got there first. If she belongs to a Claude Console organization that already has access, she can sign in to the Claude Console at https://platform.claude.com and switch to that organization. Features of the self-hosted server include dynamic workflows, a beta feature in which an agent writes a script that starts many agents and combines their results.